Inheriting a Kubernetes namespace from a departed colleague, an engineer at a ferry operator must keep the timetable tools reachable from claude.ai. She knows that it's a Claude Enterprise MCP tunnel, but she doesn't know which pods or logs answer which question.

The label `app.kubernetes.io/component=gateway` selects the gateway pods, and two containers in them have logs to check. The `tunnel-client` log shows whether Anthropic accepted the connect token: look for `relay authenticated`. The `mcp-proxy` log shows completed requests to your MCP servers: look for `request completed`, within 2 minutes of a tool call.

```bash
kubectl -n mcp-tunnel logs -l app.kubernetes.io/component=gateway -c tunnel-client --prefix --tail=-1 |
  grep -E "relay authenticated|at capacity"
kubectl -n mcp-tunnel logs -l app.kubernetes.io/component=gateway \
  -c mcp-proxy --prefix --tail=-1 --since=2m | grep "request completed"
```

The `-c` flag chooses the container. She uses the first command for connection questions and the second to follow a test call.